**Quick install of Nextflow (nextflow-development skill)**

The installation guide of the nextflow-development skill, part of Anthropic's bio-research plugin, installs Nextflow in three commands. The first fetches the installer from get.nextflow.io and pipes it to bash. The second moves the resulting `nextflow` binary into `~/bin/`. The third adds that folder to `PATH`, the list of directories that the shell searches for commands.

```bash
curl -s https://get.nextflow.io | bash
mv nextflow ~/bin/
export PATH="$HOME/bin:$PATH"
```